**The three tiers of the Statement Auditor, compared**

Anthropic's Statement Auditor template (`statement-auditor`, in the anthropics/financial-services repository) treats the generated statements it audits as untrusted. The reason given is that the upstream system producing them is out of scope for the template. Its design response is three-tier isolation, which splits the work among `statement-reader`, `reconciler` / Orchestrator, and `flagger`, each with its own tools and connectors.

| Tier | Touches untrusted documents? | Tools | Connectors |
|---|---|---|---|
| `statement-reader` | Yes | `Read`, `Grep` only | None |
| `reconciler` / Orchestrator | No | `Read`, `Grep`, `Glob`, `Agent` | `nav` (read-only) |
| `flagger` (Write-holder) | No | `Read`, `Write`, `Edit` | None |

Exposure to untrusted content is the first difference. `statement-reader` alone handles the untrusted documents, and it has the shortest tool list of the three: `Read` and `Grep`, with no connector attached.

Connectors are the second difference. The `reconciler` / Orchestrator tier is the one that holds a connector, `nav`, and its access there is read-only. It is also the only tier given `Glob` and `Agent`. It does not touch the untrusted documents.

Write access is the third. `flagger` is designated the Write-holder, meaning that it is the tier with the `Write` and `Edit` tools, alongside `Read`. It has no connectors, stays away from the untrusted documents, and produces the sign-off file `./out/signoff-<batch>.xlsx`.

Taken together, the three rows show that untrusted documents, the `nav` connector and the write tools each belong to a different tier, so no tier holds two of them.